Webhooks in Claude Managed Agents (beta on the Claude API and Claude Platform on AWS) notify your application when major events occur, so it does not have to poll. A Managed Agents session is a long-running interaction, and most real-time exchange with it happens over the SSE event stream. Webhooks complement that stream by reporting major state changes, such as a session going idle or terminating.